Before your assertion callback acts on a project code taken from a session, look that code up in your own records. A self-hosted Claude Managed Agents server relays session metadata as the API caller supplied it, placing it under `session.metadata` in the body of the callback request. Which keys get relayed is set by `inference.credentials.assertion.forward_metadata` (`CMA_INFERENCE__CREDENTIALS__ASSERTION__FORWARD_METADATA`), which has no default value and applies only when the model gateway credential supplier is `oauth_exchange`.